Kofi's automation at an architecture firm sometimes fails when it removes a callback registration from the firm's Claude organization, and the log records only the number 403. He wants the log to say something more specific than a bare status.

The Claude API's Delete Organization Webhook Endpoint method, `DELETE /v1/organizations/webhooks/{webhook_endpoint_id}`, can return the error code `sandbox_egress_restricted` with HTTP status 403. That code appears in the response body as the value of `error.details.error_code`. Kofi changes his handler to parse the body and record that field next to the status.

His handler should not assume this is the only failure. The method can also return the general HTTP errors that any Claude API method can return. Since it is in beta, it gives `404` when the header `anthropic-beta: webhooks-2026-10-07` is missing or when Anthropic has not turned the feature on for the organization.